Mid-conversation system messages in the Claude API need no beta header and are sent with the regular `client.messages.create` in the TypeScript SDK. The request keeps a stable top-level `system` marked for caching, then sends the history, the new user message and a final `role: "system"` entry. `MODEL_ID` must name a model that supports the feature.

```typescript
// STABLE_SYSTEM: unchanging prompt; history: earlier turns
const response = await client.messages.create({
  model: MODEL_ID,
  max_tokens: 16000,
  system: [
    { type: "text", text: STABLE_SYSTEM, cache_control: { type: "ephemeral" } },
  ],
  messages: [
    ...history,
    { role: "user", content: userMessage },
    { role: "system", content: "Terse mode enabled - keep responses under 40 words." },
  ],
});
```